`local_command` is an optional string on the success arm of `SDKResultMessage` in the TypeScript Agent SDK, and it requires Agent SDK v0.3.268 or later. It names the command that a turn dispatched when the command completed the turn without entering the agent loop, as `/compact` does. Arguments are never included. The field is absent on every turn that entered the agent loop and on sends that ran no command.

```typescript
local_command?: string;
```